The maintainer of an open-source library is curious whether an agent could carry a bug report all the way to merged code. He does not want to experiment on his real project.

Anthropic's claude-cookbooks repository has a Claude Managed Agents notebook for this, `CMA_orchestrate_issue_to_pr.py`, which drives an issue to a merged pull request (PR) through a mock `gh` command-line tool in about 5 minutes. Its fixture, `orchestrate/` under `managed_agents/example_data/`, contains the mock `gh` script, which persists its state in `.gh-state/`; a file `issue_42.json` describing a vague Unicode bug; and a small `src/` and `tests/` repository with the bug planted.

Two obstacles stand between the issue and the merge. The chain forces the agent to recover from a CI failure mid-flight, and to address a docstring nit from the review bot before it can merge.